**What do the two rate limit charts on the Claude Console Usage page plot?**

*I assumed the input chart counts every input token I send, cached or not. Is that right?*

No. The **Rate Limit - Input Tokens** chart plots the hourly maximum of *uncached* input tokens per minute. It shows that figure together with your current input tokens per minute rate limit and your cache rate, which is the percentage of input tokens read from the cache.

The second chart, **Rate Limit - Output Tokens**, has two metrics: the hourly maximum of output tokens per minute and your current output tokens per minute rate limit. Cache rate is listed only for the input chart. In both charts, comparing the hourly maximum with the current limit tells you how much Claude API headroom remains.